**How to send a PDF from your disk to the Claude Messages API in Python**

A PDF that has no URL can travel inside the request as base64 text. The Claude Messages API accepts it in a `document` content block, a message part that carries a file, whose `source` names the encoding, the media type and the data.

1. Open the file in binary mode, encode the bytes with `base64.standard_b64encode`, and decode the result to a UTF-8 string.
2. Put the string in a `document` block with `"type": "base64"` and `"media_type": "application/pdf"`.
3. Add the question as a `text` block after the document. Placing PDFs ahead of text is a recommended practice for best results.

```python
import base64
import anthropic

with open("document.pdf", "rb") as f:
    pdf_data = base64.standard_b64encode(f.read()).decode("utf-8")

client = anthropic.Anthropic()
message = client.messages.create(
    model="claude-opus-5-6",
    max_tokens=1024,
    messages=[
        {
            "role": "user",
            "content": [
                {
                    "type": "document",
                    "source": {
                        "type": "base64",
                        "media_type": "application/pdf",
                        "data": pdf_data,
                    },
                },
                {"type": "text", "text": "Summarize the table on page 4."},
            ],
        }
    ],
)
print(message.content)
```

The prompt's "page 4" should be the logical page number, meaning the number that a PDF viewer displays. Use that numbering whenever a prompt points to a page.

If the PDF sits on a server and you still want to send it inline, replace the file read with a download:

```python
import httpx2

pdf_data = base64.standard_b64encode(
    httpx2.get(pdf_url, follow_redirects=True).content
).decode("utf-8")
```

Here `pdf_url` holds the file's address. The rest of the request stays the same, since the `document` block only needs the encoded string in `data`.